A freelance developer's dashboard chart keeps breaking after several AI-assisted fixes, and she wants to know whether a newer model has ever cracked a bug that an older one kept missing. One case came from bolt.new's early testing of Claude Opus 4.6, reported in Anthropic's February 9, 2026 article. A developer there had a waterfall graph bug that had failed five-plus attempts with the previous model. Claude Opus 4.6 diagnosed it on the first try. It found eight parallel HubSpot API searches firing simultaneously. It also found additional queries that bypassed rate-limit protection because they used raw fetch instead of the project's rate-limited wrapper, the code through which those calls were supposed to pass.